A developer at a publishing house has written a script that pulls text out of editors' manuscripts in Google Docs. It misses chapters kept in separate tabs, and he can't tell how suggested edits appear in what comes back. He is allowed to read these files and needs to work out what is going wrong.

For this, Automations.app's Google Docs Skills plugin in the Claude marketplace includes `google-docs-api-read-planning`. The skill plans or debugs authorized Google Docs API reads, including tab traversal, suggestions view and export boundaries. Tab traversal, meaning moving through a document's tabs, relates to his missing chapters, and suggestions view relates to the editors' proposed changes. Two limits define its scope: the reads must be authorized, and the plugin describes this work as read-only Docs API planning. He can also use it to plan a new read, since it covers planning as well as debugging.